A data analyst built a Claude Code skill that compares reports. One day he passes a single file name, and a stray `$2` shows up in the instructions Claude receives. He had expected the unused slot to disappear.

Claude Code treats the two kinds of placeholder differently when an argument is missing. An indexed placeholder with no corresponding argument, such as `$2` when only one argument was passed, stays in the skill content unchanged. A named placeholder, declared in the `arguments` frontmatter list, expands to an empty string when nothing matches it.

For an optional value that should vanish when omitted, he can use a name:

```yaml
---
name: review-report
description: Review a report
arguments: [file, notes]
---

Review $file. Extra notes: $notes
```

Running `/review-report sales.csv` fills in `$file` and leaves nothing where `$notes` was.